**Transparent proxy**

A transparent proxy intercepts traffic at the network level, so the client doesn't need to be configured to use it. It can handle raw redirected TCP connections. Squid and mitmproxy, each in transparent mode, are examples. A regular proxy works differently: clients must explicitly connect to it and speak HTTP CONNECT or SOCKS. In Claude Code and Agent SDK deployments, a transparent proxy is the target when iptables redirects outbound traffic from tools that ignore `HTTP_PROXY`/`HTTPS_PROXY`.